A recruiting tool built on Claude Managed Agents has two consumers of the same session. A browser view shows a candidate summary as it is being written, and a background job saves finished summaries to a database. The developer wonders whether the job must also stitch the partial text together to avoid losing anything.

It does not. The partial text comes from live previews, an opt-in feature that delivers text fragments while the model is generating. The buffered `agent.message` event, sent once the model request has finished, is always the authoritative record. A client that ignores previews still receives a complete and correct stream.

The background job can therefore open `GET /v1/sessions/{id}/events/stream` without the `event_deltas[]` parameter and store the content of each `agent.message`. The browser view opts in to previews for display, and it replaces the previewed text with the buffered message when that arrives.